Design, the Claude Marketplace plugin for design workflows, can be used for research synthesis. Its listing demonstrates this with the prompt "Synthesize findings from our last 5 user interviews into actionable insights". In the example, the input is the findings from five user interviews, and the requested output is a set of insights that can be acted on.